"Control plane" and "data plane" name the two halves of the recommended setup for Claude Managed Agents. The control plane covers creating and updating agents and environments. It belongs to the CLI: both are defined as version-controlled files, and `ant apply` syncs them. The data plane covers sessions, which application code starts with the stored agent ID. SDK calls such as TypeScript's `client.beta.agents.create` and `client.beta.environments.create` are for cases where provisioning has to be programmatic.